Claude Sonnet 5 has no support for `system` messages, which rules it out as a listed backup model for Claude API requests that contain them. Two features are affected: mid-conversation changes and per-message effort, the latter because it's sent as a `system` message. Claude Opus 4.8 raises no error for per-message effort but disregards it. Check these points when building the `fallbacks` list for the server-side fallback beta.